**Editorial review: a draft newsletter blurb for "AI Fluency for creative work"**

A design studio drafted this description of the Claude Academy course for its staff newsletter:

> "AI Fluency for creative work" is a course for visual artists, written by Anthropic alone. It teaches three skills: Delegation, Description, and Discernment. Its Creative Value Lens measures Time, Effort, and Resources. The material is in the public domain.

**Audience.** "Visual artists" is too narrow. The course is for creators, writers, illustrators, designers, musicians, and other makers.

**Authorship.** Anthropic wrote and developed the course in partnership with Professor Rick Dakan (Ringling College of Art and Design) and Professor Joseph Feller (University College Cork), who are the creators of the AI Fluency Framework. Both need credit.

**Skills.** One competency is missing. The 4D Framework, through which the course builds practical AI collaboration skills, consists of Delegation, Description, Discernment, and Diligence.

**The lens.** Time, Effort, and Resources belong to the other tool, the Production Lens. The Creative Value Lens is the first analytical tool, and it names three kinds of value that creative work produces: Creative Expression, Human Connection, and Distinctiveness. The course also explores how they interact and how authenticity relates to a work's value.

**Rights.** The course is copyright 2025 Rick Dakan, Joseph Feller, and Anthropic, and it is released under the CC BY-NC-SA 4.0 license.

**Revised blurb:**

> "AI Fluency for creative work" helps writers, illustrators, designers, musicians, and other makers collaborate with AI using the 4D Framework: Delegation, Description, Discernment, and Diligence. Developed by Anthropic with Professors Rick Dakan and Joseph Feller, it introduces the Creative Value Lens, covering Creative Expression, Human Connection, and Distinctiveness. Released under CC BY-NC-SA 4.0.